When a decision needs judgment, an AI agent working in Asana sends it to the person who owns it, while the agents do the work themselves. After people complete a step, the following step goes to the agents. This two-way pattern is described in the Claude Marketplace listing for Asana, the agentic work management platform, under the name "Human-agent handoffs."